# In the session and after it: a comparison for "Cyber at the Frontier, Level 1"

Anthropic's workshop "Cyber at the Frontier, Level 1: Defend at the Speed of AI" includes work done during the session and material that attendees take away. The table sets the two side by side for three topics.

| Topic | During the workshop | What attendees leave with |
|---|---|---|
| Claude Security plugin | A walkthrough in a guided browser simulation | A link to point the plugin at one repository of their own |
| Incident response | Building a plan with clear owners | A first-hour incident response plan |
| Follow-up | Not listed among the five parts | 30-day next steps and three numbers to track |

The plugin row holds the main difference. In the part called "find and fix", participants follow a single flaw from scan to draft fix inside the simulation. They read the plugin's checked findings and review a draft fix, which a person approves. Running the plugin on a repository of one's own is a separate step, and Anthropic notes that it needs Claude Code and paid access.

The incident plan is limited in scope to the first hour of an incident. It is made in the part called "plan your first hour".

For follow-up, the three numbers that Anthropic names are the time from finding to a fix running in production, people-minutes per fix, and findings closed with proof.